**Quick check before I write this workflow: with the Claude Code Base Action I have to pick either an inline prompt or a prompt file, and I can't pass both at once. Right?**

Correct. The Claude Code Base Action (`anthropics/claude-code-base-action`) takes its prompt from one of two inputs. `prompt` carries the text to send to Claude Code, and `prompt_file` carries the path to a file that contains it. Each defaults to an empty string, but one of them must be provided, and supplying both is not allowed.

A step that reads its prompt from a file looks like this:

```yaml
- name: Run Claude Code with prompt file
  uses: anthropics/claude-code-base-action@beta
  with:
    prompt_file: "/path/to/prompt.txt"
    claude_args: '--allowedTools "Bash(git:*),Read,Glob,Grep"'
    anthropic_api_key: ${{ secrets.ANTHROPIC_API_KEY }}
```